The brand manager at a hotel group spends Fridays fixing colleagues' decks, where stray typefaces and unapproved colors creep in whenever someone adds or reworks a slide. She worries that an AI tool would make the problem worse.

Claude for PowerPoint, Anthropic's add-in for Pro, Max, Team and Enterprise plans, addresses this with template awareness. Claude reads four things in the open deck: the slide master, the layouts, the fonts and the color scheme. It uses them when it generates new slides and also when it edits existing ones, so a revision draws on the same design as a new addition. Its aim is template compliance without introducing off-brand elements. This is a goal and not a guarantee, so she should still look over the changes. The add-in is not recommended for final client deliverables without human review.